Five tools, named `search_company`, `get_company`, `get_etablissements`, `get_dirigeant_companies` and `check_name_availability`, appear together on one Claude marketplace listing at claude.com. They belong to a plugin that looks up French companies using data from the Registre National des Entreprises (RNE) and is provided by the French company-formation platform Contract-Factory. The plugin with this set of tools is Contract-Factory — Sociétés & SIREN.